Before reporting that Claude Code fails with a screen reader, magnifier or terminal, gather four details: which operating system you run, which terminal application you use, what your assistive technology is called, and which version of it is installed. On a Mac, that could be macOS, iTerm2, and VoiceOver along with its version. These details make up the accessibility report you submit on the Claude Code issue tracker, at https://github.com/anthropics/claude-code/issues, with the assistive technology named in the title.